**Our request snapshot tests compare raw JSON. Will the enum cleanup in API version 2026-10-21 break them?**

*We record what the Claude SDK sends and diff it in CI. I saw that some enums were dropped, and I'm bracing to regenerate every fixture.*

This particular change leaves your fixtures alone, since the JSON that the SDK sends and reads stays the same. What moved is the typing in your source code. Before `2026-10-21`, a required field with exactly one possible value had its own enum type with a single member. Such fields are now constants, and those enum types no longer exist. The C#, Go, Java, PHP, and Ruby SDKs are affected, along with one flag of the `ant` CLI. Expect to edit code that names the removed enums.